**`inferenceBedrockProfile`: using a named AWS profile**

`inferenceBedrockProfile` is the managed-configuration key that tells Claude Desktop on 3P which named AWS profile to use for Amazon Bedrock. Setup has three steps:

1. Install AWS CLI v2 on each device.
2. Define the profile in the device's AWS config file: `~/.aws/config` on macOS and Linux, `%USERPROFILE%\.aws\config` on Windows.
3. Set `inferenceBedrockProfile` to the profile's name.

IT can distribute the config file through device-management tooling, so users don't need to run `aws configure sso`.